When Terraform runs in a pipeline instead of at someone's terminal, the credential that Anthropic's README prescribes for managing an Anthropic organization is a workload identity federation profile. That profile should carry the `org:admin` scope. Because it is a profile, `ANTHROPIC_API_KEY` and `ANTHROPIC_AUTH_TOKEN` should be unset. These instructions apply to the Anthropic Terraform provider, installed from `anthropics/anthropic`.